**We'd like to set a default installation setting on every marketplace in a loop, including employees' personal ones. Will that go through?**

The calls aimed at personal marketplaces will fail. The Plugins API for Claude Enterprise returns `403` for a request that uploads to, changes the served version of, or sets the default for a member's plugin or personal marketplace. Leave those out of the loop, since adding the right scope to the key doesn't lift this restriction.

Deletion is treated differently. Removing a member's plugin through the API is allowed:

```
DELETE /v1/organizations/plugins/{plugin_id}
```